In an open-source model router, each model has one true-or-false flag called `supported`. A contributor's patch reuses that flag to print a second label, which tells users that the provider can keep nothing from their calls. Every Claude model has the flag set, so every one gets the label.

Two separate facts are being merged. The Claude Messages API (`/v1/messages`) is available on all Claude models, so `supported` is correct across the board. Zero data retention (ZDR) is stated differently: the API is eligible, and restrictions apply to Covered Models, the group of models that Anthropic singles out under that name. Eligibility is therefore not given as identical for every model.

The maintainer should keep the flag for availability only. Any ZDR label belongs in a separate field that reads "Eligible (restrictions apply to Covered Models)" and is never derived from availability.